The Foundation Models framework from Apple gained Claude as a `LanguageModel` through a Swift package that Anthropic released in beta on June 9, 2026. Unlike Apple's on-device model, Claude ran server-side. Swift code called it through the same `LanguageModelSession` API used for the on-device model, on iOS 27, macOS 27, visionOS 27, and watchOS 27 (beta).